A treasurer has already worked out what her company's shareholders require and what its borrowing costs after tax. She needs to blend the two into one rate and is unsure how much weight each deserves.

The blended rate is the weighted average cost of capital (WACC). The `dcf-model` skill in the model-builder plugin of Anthropic's financial-services GitHub repository derives the capital structure weights this way:

```
Market Value Equity = Current Stock Price × Shares Outstanding
Net Debt = Total Debt - Cash & Equivalents
Enterprise Value = Market Cap + Net Debt

Equity Weight = Market Cap / Enterprise Value
Debt Weight = Net Debt / Enterprise Value

WACC = (Cost of Equity × Equity Weight) + (After-Tax Cost of Debt × Debt Weight)
```

Equity is taken at market value, and debt is taken net of cash and equivalents. Both are divided by enterprise value, their sum, and each weight multiplies its own cost.